**`session.thread_status_idle` as the `break` case on a thread stream**

`session.thread_status_idle` reports that a session thread in Claude Managed Agents (beta) has completed its turn and is now idle. A Python loop reading that thread's stream uses it to stop iterating:

```python
for event in stream:
    match event.type:
        case "event_delta":
            print(event.delta.content.text, end="")
        case "session.thread_status_idle":
            break
```

The similar-looking `session.status_idle`, without `thread_`, plays the same role in a preview loop on the session-level stream, `GET /v1/sessions/{session_id}/events/stream`. Here `stream` is a thread stream opened with `event_deltas=["agent.message"]`.